**Keeping the cache through an effort change on Bedrock, Agent Platform or a Claude apps gateway**

A team that reaches Haiku 5.5, Sonnet 5.5 or later, Opus 5.5 or later, or Fable 5.1 or later through a Claude apps gateway, Amazon Bedrock or Google Cloud's Agent Platform may want effort level changes in Claude Code to leave the prompt cache in place, so that the history isn't reread uncached. A HIPAA configuration or `CLAUDE_CODE_DISABLE_EXPERIMENTAL_BETAS` rules that out. Otherwise it depends on the installed version: these setups need Claude Code v2.1.347 or later.